# Worked Example: Reading the Hookify Rule `require-tests-run` Against Two Transcripts

Hookify, a plugin in Anthropic's claude-plugins-official repository, defines hook rules as markdown files. This is the full text of its example rule `require-tests-run`:

```markdown
---
name: require-tests-run
enabled: false
event: stop
action: block
conditions:
  - field: transcript
    operator: not_contains
    pattern: npm test|pytest|cargo test
---

**Tests not detected in transcript!**

Before stopping, please run tests to verify your changes work correctly.

Look for test commands like:
- `npm test`
- `pytest`
- `cargo test`

**Note:** This rule blocks stopping if no test commands appear in the transcript.
Enable this rule only when you want strict test enforcement.
```

Everything between the `---` lines is YAML frontmatter: the name, the enabled flag, the `stop` event, the `block` action and a `conditions` list. Everything below is the message displayed on a match.

As shipped, the rule is off, because `enabled` is `false`. Its closing note reserves it for cases where strict test enforcement is wanted, since it blocks stopping. Suppose it has been enabled for that reason, and consider two transcripts.

**Transcript A includes `pytest`.** The single condition applies `not_contains` to the `transcript` field with the pattern `npm test|pytest|cargo test`. One of the three commands is present, so the rule is not meant to trigger.

**Transcript B includes none of the three commands.** This is the case the condition is written for. The rule is meant to trigger, and its action is `block`. The message starts with "Tests not detected in transcript!", asks for tests to be run before stopping so that the changes are verified to work correctly, and points to `npm test`, `pytest` and `cargo test` as the commands to look for.